A freelance developer is building two versions of a calendar widget: one shows a consultant only her own video calls, and the other gives an office manager a view across everyone's calls. He wants to know whether the two need different permissions.

The Zoom plugin for Claude (`partner-built/zoom-plugin` in the anthropics/knowledge-work-plugins repository) includes a reference of Zoom's classic OAuth scopes, taken from Zoom's developer documentation. A scope is a named permission that an app requests. The reference describes `meeting:read` as "View your meetings" and `meeting:read:admin` as "View all user meetings". Both list the same set of associated APIs, so the difference lies in whose meetings are visible and not in which calls are listed. The consultant's widget matches `meeting:read`, and the office manager's matches `meeting:read:admin`.